Rafael's weather-station agent has a hand-written loop, and he is adapting it so Claude's script can call his sensors. Programmatic tool calling in the Claude Messages API runs that script in a container through the code execution tool, so the loop must return the container's ID. In Python:

```python
messages = [{"role": "user", "content": QUESTION}]
container = None
while True:
    resp = client.messages.create(
        model="claude-sonnet-5", max_tokens=4096,
        tools=TOOLS, messages=messages, container=container,
    )
    if resp.stop_reason not in ("tool_use", "pause_turn"):
        break
    container = resp.container.id
    messages.append({"role": "assistant", "content": resp.content})
    if resp.stop_reason == "tool_use":
        messages.append({"role": "user", "content": run_tools(resp)})
```

`TOOLS` holds the code execution tool plus tools marked with `allowed_callers`, and `run_tools` is his own function that runs each call and returns the results. The loop exits on any stop reason other than those two. Tool results are appended only on `"tool_use"`; on `"pause_turn"`, the loop sends the response back and continues. Claude Haiku 4.5 doesn't support the feature.